Support staff at a software shop sometimes paste enormous log dumps into an internal assistant. Dele, who maintains it, rejects those oversized messages, but the rejection notice repeats the entire paste and buries his one-line explanation.

His rejection comes from a `UserPromptSubmit` hook in the TypeScript Claude Agent SDK, and that hook's `hookSpecificOutput` has a boolean for this case. When the top-level `decision` is `"block"`, `suppressOriginalPrompt` omits the original prompt from the block message:

```typescript
return {
  decision: "block",
  reason: "Please paste a shorter excerpt.",
  hookSpecificOutput: {
    hookEventName: "UserPromptSubmit",
    suppressOriginalPrompt: true,
  },
};
```

The flag and the decision live at different levels: `decision` is on `SyncHookJSONOutput` itself, and `suppressOriginalPrompt` is nested. A `UserPromptSubmit` output can also set two optional strings, `additionalContext` and `sessionTitle`.